**Create a federation issuer, see the existing ones. Claude API. Which calls?**

Both operations use the same collection path in the Claude API's workload identity federation endpoints, and the HTTP method decides what happens. A `POST` creates a federation issuer, and a `GET` lists the federation issuers:

```
POST /v1/organizations/federation_issuers
GET  /v1/organizations/federation_issuers
```

Authenticate each request with an OAuth access token that has the `org:admin` scope. You can get one from `ant auth login --scope org:admin` or from a workload identity federation rule. An Admin API key will not be accepted for either call.